`CLAUDE_CODE_ENABLE_BG_SHELL_PRESSURE_REAP` is an environment variable that version 0.3.340 of the Claude Agent SDK for TypeScript added. With it set, a headless session that is idle stops its background commands when memory runs critically low. The behavior depends on the variable being set, the session being both headless and idle, and memory reaching a critically low level.